`QUICKDESIGN_TOKEN`, `--token` and `--token-stdin` are the three ways the QuickDesign CLI (`@quickdesign/cli`) authenticates in continuous integration (CI) without opening a browser. Each one supplies a Supabase JWT (JSON Web Token). The environment variable is set in front of a command, the `--token` flag passes the JWT to `login` as an argument, and `--token-stdin` reads it from a pipe:

```bash
QUICKDESIGN_TOKEN=<supabase-jwt> quickdesign spy brands
# or
quickdesign login --token <supabase-jwt>
# or
cat my-token.txt | quickdesign login --token-stdin
```

The `login` command's CI flags also include `--timeout <ms>`.